Omar is copying the opening lines of a Python weather server into his editor and notices two imports he never installed. He starts typing extra install commands, wondering whether he skipped a step:

```python
import httpx2
from pydantic import BaseModel, Field
```

No step was missed. His project uses the Python SDK for the Model Context Protocol (MCP), version 2.4.0 or higher, and he installed it with `uv add "mcp[cli]"`. `httpx2` is the HTTP client that the SDK itself depends on, and `pydantic` is the library the SDK uses for schemas, so installing the `mcp` package already brought both of them in. Omar deletes the extra commands and imports the two libraries directly: `httpx2` to call the weather API and `pydantic` to define the data his tools return.